**Q: New to this. The user finishes signing in with Claude, then my login service throws out the ID token. What should I look at before anything else?**

Start with the token's header. An ID token from Sign in with Claude, which is in beta, carries an `alg` value there that names the algorithm Anthropic used to sign it, either ES256 or RS256. Read that value, then find out which algorithm your library or login service expects, and compare the two. For example, a header that says ES256 paired with a service configured for RS256 is an algorithm mismatch. ES256 is what Anthropic uses for your app unless the app was switched to RS256 in the Claude Console, so that particular mismatch is worth ruling out first.